An IT administrator at a university press pulls the spending caps for her Claude Enterprise organization and expects the cap she created yesterday to be the first row. It turns up far down the list, and she suspects her script is shuffling the results.

Her script is fine. For a Claude Enterprise organization, the Claude API's List Spend Limits endpoint (`GET /v1/organizations/spend_limits`) groups limits by scope type, meaning the kind of thing each limit applies to. The groups arrive in this order: `organization`, `seat_tier`, `rbac_group`, `organization_service`, `user`. Within one type, limits come in a fixed order that is not creation order. Newest-first ordering is how Claude Console organizations are listed.

To see recent caps first, she can sort the results herself on each limit's `created_at` field. The endpoint is in beta and requires `spend-limit-reads-2026-09-26` in the `anthropic-beta` header.